# Design note: extending Claude Desktop's automatic restart to Windows devices

**Context.** Our third-party (3P) Claude Desktop fleet has `disableAutoUpdates` set, and we install versions ourselves. On Windows, asking people to quit and reopen isn't reliable: without a click on **Relaunch to update**, the earlier version can start again, whereas signing out of Windows and back in does move the person forward. We propose the automatic restart, which `installedUpdateEnforcementEnabled` turns on and `installedUpdateEnforcementHours` times.

**Behavior on Windows.** The restart covers `.msix` package installs. Claude Desktop closes, changes to the newest version on the device, and may be opened again by Windows.

**Risks to plan for.**

- If Windows leaves the app closed, scheduled tasks and other background work don't run until somebody opens Claude Desktop.
- On computers used by more than one person, the switch can end the tasks of other signed-in users, and the version it selects can be one installed for somebody else.

**Placement.** Both keys go where `disableAutoUpdates` already lives, such as the same MDM profile or configuration file. Splitting them has a trap: when an MDM profile limited to app-behavior keys sets `installedUpdateEnforcementHours`, the device disregards `installedUpdateEnforcementEnabled` from any other source, a configuration file or bootstrap server included. Such a profile has to carry the enabling key too.

**Sequence.** We first bring all devices to a version that supports the restart keys, and add the keys afterward. Earlier versions can greet users with a configuration warning on each launch, or can reject the managed configuration containing the keys while also ignoring the device's own configuration.